An overnight code migration agent uses the Resumable Messages beta of the Claude Messages API, in which one turn can span several requests. When the API cuts a request short on time, the developer's current code restarts the whole task from scratch and discards the progress.

A better first move is to see whether the turn can be resumed. Such a response has `stop_reason: "server_timeout"`, a value that only requests with Resumable Messages enabled receive. The next step depends on the `type` of the `stop_details.resumption` object:

- If the type is `available`, the agent resumes the turn using the token in that object.
- Any other type is the case in which the response has no token, and it needs separate handling.

The agent should compare the type against `available` before looking for a token. In either case, the timed-out response counts as truncated, since its `content` holds only the complete blocks.